# Handoff memo: register our key on Claude Models on Google Cloud (Anthropic managed)

Hi Noor,

The Cloud KMS key is created, labeled, and shared with Anthropic's service account. Your part is to register it as our customer-managed encryption key (CMEK). We run Claude Models on Google Cloud (Anthropic managed), which has no separate procedure for this: the Claude Platform steps are the ones to follow. You need the `roles/claude.admin` IAM role rather than Organization Admin, and you open the Claude Console from Google Cloud.

**Where to go.** Keys live in the **Encryption keys** section of the Console's Data retention page, at `platform.claude.com/data-controls/retention#encryption-keys`. Should the section be missing, switch the dropdown at the top to **Organization**.

**What to enter.** Click **Add key** and type a **Display name**. A provider prompt may appear; in that case pick **Google Cloud KMS** and click **Continue**. The dialog box then shows an **Organization label**. Compare it with the label on the key before going on. Paste the full resource name into **Key resource name** and click **Add**. The name has this shape:

```text
projects/<your-project-id>/locations/<region>/keyRings/<your-keyring-name>/cryptoKeys/<your-key-name>
```

**How to test it.** The key now shows in the **Encryption keys** list. Click **Verify** beside it. **Connected** tells you the check passed. **Connection failed** tells you it did not; send me a message and we'll go through Anthropic's CMEK troubleshooting steps together.

**Where to stop.** Please don't attach the key to a workspace yet. That step is permanent, since the key can't be removed or replaced afterward, and we haven't agreed on which workspace gets it.